A ceramics instructor built an iPhone app that suggests glaze adjustments, and she wants it in her students' hands without renting a server or hiding a secret key inside the binary.

App Attest covers both wishes. It is an authentication mode in Claude for Foundation Models, the beta Swift package that brings Claude into Apple's Foundation Models framework on iOS, macOS, visionOS and watchOS 27 (all in beta). Each installation proves it is a genuine build of her registered app, and Anthropic issues the device a short-lived access token billed to her workspace. She ships no API key and operates no proxy.

```swift
let model = ClaudeLanguageModel(
  name: .sonnet5,
  auth: .appAttest(clientID: "clid_...")
)
```

The client ID comes from an app integration created in the Claude Console. Two limits apply: requests must go to the Claude API at `api.anthropic.com`, and the app must run on a physical device.